A plant using Claude for Manufacturing cannot rename the headings or fields in its config profile. The reason is how the profile gets read: the plugin's other skills find what they need by heading match, so the names have to stay as defined. The definition of those names, and of the storage format around them, is set out in one contract document, the `onboarding` skill's reference file `config-profile.md`, which ships with the plugin in the anthropics/claude-plugins-official GitHub repository.